**Review conversation: inheriting a homegrown eval**

Two engineers discuss an eval that a former teammate wrote for their Claude API app, ahead of running `/claude-api hillclimb` to iterate on the app against it.

**Mara:** The script prints one pass rate and exits. I was about to write a fresh runner with better logging.

**Devin:** Look around the repository first. A wrapper for this eval may already save what we need, and we should check before building anything.

**Mara:** What exactly do we need?

**Devin:** For each case: the complete transcript, the `model`, the `usage` with input, output and cache token counts, and the grade dict. A lone aggregate number won't do for hill-climbing.

**Mara:** I found a wrapper that claims to write those. There is no recent results file, though.

**Devin:** Then run it once. A recent file would have been fine to work from, but without one, a run shows us that it works and what the output looks like.

**Mara:** It works. It also retries failed cases and records tokens only for the last attempt.

**Devin:** That has to change. Retries should be visible in cost accounting, not quietly absorbed.

**Mara:** After that fix, do we start round 1?

**Devin:** Not yet. This eval wasn't produced by `/claude-api build-eval`, so it never had the audit checks. We audit the cases, the runner and the grader.

**Mara:** Isn't there a short list of checks that must pass before the first round?

**Devin:** There is, but it's only the must-pass subset. The full audit is longer.